In April 2025 a consultant in São Paulo read about Claude's new in-depth search mode and wanted to know whether she could use it and how. At its launch on April 15, 2025, Research was available in early beta for Max, Team and Enterprise plans in the United States, Japan and Brazil. Being in Brazil, she qualified if she had one of those plans, and she would turn it on by toggling the Research setting in chat. A later editor's note on Anthropic's announcement adds a detail about plan names: mentions of Max in that post from before October 30, 2026 include what are now the Max and Ultra plans.